**Decision guide: which accessor reads this Claude API response in Go?**

The Anthropic Go SDK (`github.com/anthropics/anthropic-sdk-go/v2`) offers several ways to read a response. In this guide, `res` is a response struct with an illustrative `Name` property, and `res.JSON` is its per-property metadata.

**The property is optional.** Check `res.JSON.Name.Valid()` before using `res.Name`. A missing property, a `null` or a failed unmarshal each make it false and leave the field at its zero value.

**The value can be one of several object types.** It is a union, which the SDK flattens into one struct containing the fields of all object variants. Convert it with an `.AsFooVariant()` method, or with `.AsAny()` if the type has one. The content blocks of a message are a real case:

```go
message, err := client.Messages.New(context.TODO(), anthropic.MessageNewParams{
	MaxTokens: 1024,
	Messages: []anthropic.MessageParam{
		anthropic.NewUserMessage(anthropic.NewTextBlock("What is a quaternion?")),
	},
	Model: anthropic.ModelClaudeOpus5_6,
})
if err != nil {
	panic(err.Error())
}
for _, block := range message.Content {
	if textBlock, ok := block.AsAny().(anthropic.TextBlock); ok {
		fmt.Println(textBlock.Text)
	}
}
```

A type switch on `.AsAny()` serves the same purpose when several variants need their own handling.

**The union can hold a primitive.** Look in the same flattened struct for a field with the prefix `Of` and the tag `json:"...,inline"`. Such fields appear beside the object properties.

**The struct has no field for the property.** The API may have a feature that the SDK does not yet define. Undefined properties are kept in the `ExtraFields` map, and `.Raw()` returns their raw JSON:

```go
body := res.JSON.ExtraFields["my_unexpected_field"].Raw()
```